Lucia, a translator, had remembering switched off in Claude Enterprise when her client-glossary project, migrated from Claude Desktop on a cloud provider, moved to her Claude account. The project arrived without what Claude had learned in it.

With memory migration and **Chat and Cowork unified** on, a migrated project moves without its memory when the user's memory setting is off. That memory stays in Claude Enterprise on her computer. Anthropic can turn on a later upload for the organization. With it on, Claude Desktop 7.37095.0 or later adds the memory to the project in her account once memory is on for her. It doesn't do so if she has shared or archived the project since it moved, so she should hold off on both. In a HIPAA-ready organization, the memory doesn't go to the account at all.